Value is the third of the three groups of success metrics for an organization's Claude Cowork rollout, and it answers the question "Is it paying off?" Claude Cowork is Anthropic's product for delegating multi-step knowledge work to Claude. Of the three groups, value is the hardest to fill in. Time saved is the easiest number to reach for, but it overlooks the largest source of impact, which is work that wasn't happening before the rollout.